Marisol is a front-end developer at a furniture retailer. Her job this week is the part of a Zoom integration that runs on the shopper's side, and she is unsure what her code should do first and where the token it needs should come from.

The Zoom plugin, a partner-built Claude plugin in Anthropic's knowledge-work-plugins GitHub repository, helps with planning, building, and debugging Zoom integrations. Its Cobrowse SDK skill includes a customer integration example that addresses her question. According to that example, a customer-side integration should follow three steps in order:

1. Initialize the SDK.
2. Fetch a server-generated token.
3. Start a session.

The token is described as server-generated, so Marisol's customer-side code fetches it from a server instead of creating it. She places that fetch after SDK initialization and starts the session only once the token has arrived.